Ambiguities in the lifecycle of MCP Tasks and gaps in conformance can stand in the way of stabilizing the `io.modelcontextprotocol/tasks` extension. Where they block stabilization, they have to end up either resolved or explicitly dispositioned. This requirement is one of the success criteria in the charter of the Tasks and Events Working Group, the Model Context Protocol (MCP) group responsible for stabilizing Tasks and promoting it into the core protocol.